A logistics company runs Claude across several departments, and its security engineer has been asked to get Claude events into the alerting pipeline that already collects events from other tools. Her current workaround is asking administrators what happened and typing up the answers each week.

The Compliance API replaces that manual step. It gives Claude Enterprise and Claude Console customers programmatic access to their organization's Activity Feed, a list of activity events such as a chat being created. Security, legal, and compliance teams use the API for three jobs: auditing activity, retrieving or deleting content, and feeding events into downstream tooling. Her pipeline is the third case.

She writes a job that calls `GET /v1/compliance/activities` with a key carrying the `read:compliance_activities` scope, then forwards the returned `Activity` records to the pipeline.